# Worked example: reading a response that contains an advisor call

With the advisor tool (beta header `advisor-tool-2026-03-01`) in the Claude Messages API, the executor model that handles the request can ask a separate advisor model for a plan. Below is part of the assistant `content` from a successful call with Claude Opus 4.8 as the advisor.

```json
[
  {
    "type": "server_tool_use",
    "id": "srvtoolu_abc123",
    "name": "advisor",
    "input": {}
  },
  {
    "type": "advisor_tool_result",
    "tool_use_id": "srvtoolu_abc123",
    "content": {
      "type": "advisor_result",
      "text": "Use a channel-based coordination pattern..."
    }
  }
]
```

**First block.** `server_tool_use` marks the moment the executor asked for advice. Its `name` is `"advisor"`, and its `input` is `{}` on every call. The executor has no way to send a question or a hint through that field, because the server assembles what the advisor sees from the transcript.

**Second block.** `advisor_tool_result` comes after it. The `tool_use_id` repeats the first block's `id`, which ties the answer to the call, and `content` holds the advice.

**The variant.** `content.type` tells you which form the advice takes, and the advisor model decides it. Here it is `advisor_result`, so the guidance is readable in `text`. Had the advisor been `claude-opus-5-6`, `content` would look like this:

```json
{
  "type": "advisor_redacted_result",
  "encrypted_content": "EqQBCkYIBRgCIiQ5ZjE0N2M2OC0yYWIxLTRkZTktYjA3ZC1hZTUyMzkxYjhkMmU..."
}
```

**The next request.** Whichever form arrives, include the block in later requests exactly as received. Your application does no decryption: the server decrypts `encrypted_content` so that the executor can use the advice.